**Reading the Activity Feed: An Overview of the Design Space**

Building a production integration on the Claude Compliance API involves three decisions that the endpoints themselves do not make for you. The first is how the client consumes the Activity Feed, the stream of `Activity` objects served at `/v1/compliance/activities`. The second is how the integration's output correlates with a security information and event management (SIEM) system. The third is where long-term copies of activity and content are kept.

Whatever is decided, access starts with a credential. The Compliance Access Key or Admin API key that reads the feed must carry the `read:compliance_activities` scope.

For the first decision there are two patterns. In *window polling*, the client periodically asks for everything between two timestamps, given as `created_at.gte` and `created_at.lt`. In *cursor-driven incremental reads*, the client saves a cursor from one response and sends it with the next request. The `Activity` objects that come back are identical in both cases. What separates the patterns is only the state that the client holds between calls.

Two timing facts bound every design. An activity becomes queryable within 1 minute of occurring, and it stays in the feed for 6 years. The feed's history also has a starting point: recording begins when the Compliance API is first enabled for the organization, and nothing earlier is backfilled. One category departs from this rule. An organization enrolled in Access Transparency has those events recorded even while the Compliance API is off, so its feed may contain some Access Transparency events that predate enablement.